**I'm nervous about an AI editing my books. With the QuickBooks plugin, do I get a say before Claude changes something?**

You do. In Intuit QuickBooks in Claude, you control when Claude asks before making changes in QuickBooks. That control is set per tool in your connector settings, and changes are logged.

When you request a change, such as categorizing last month's transactions, review what Claude proposes and select "Allow once," "Always allow," or "Decline." In Cowork, the choices are "Allow for this task," "Allow for all tasks," or "Deny."

Claude can make changes without asking each time if you select "Always allow" or "Allow for all scheduled runs," or use Auto or Skip mode.